A `web_fetch_tool_result` block is where the Claude API reports the outcome of a web fetch, including a failed one. On failure, the block's `content` has the type `web_fetch_tool_result_error` and an `error_code`, while the HTTP response itself is a 200. Claude is given that error result, and the turn continues.

```json
{
  "type": "web_fetch_tool_result",
  "tool_use_id": "srvtoolu_a93jad",
  "content": {
    "type": "web_fetch_tool_result_error",
    "error_code": "url_not_accessible"
  }
}
```